While reviewing a junior developer's pull request, Kofi notices that the Windows app saves a pointer whenever a user gains power over small-group rooms but does nothing when that power is taken away. He wants to point to the missing piece.

The Zoom Windows Meeting SDK reports the removal of breakout room roles through five callbacks on `IMeetingBOControllerEvent`, none of which takes arguments:

- `onLostCreatorRightsNotification`
- `onLostAdminRightsNotification`
- `onLostAttendeeRightsNotification`
- `onLostDataHelperRightsNotification`
- `onLostAssistantRightsNotification`

The example listener in the partner-built Zoom plugin's breakout rooms guide, in Anthropic's knowledge-work-plugins repository, sets the matching stored interface pointer to `nullptr` in each one:

```cpp
void onLostAdminRightsNotification() override {
    std::cout << "[BO] Lost ADMIN role" << std::endl;
    m_boAdmin = nullptr;
}
```

Kofi can ask for the same treatment of all five pointers, so that a null check shows whether the user still holds a role.